**Recording a change to the Anthropic TypeScript SDK**

A change to a public type in the Anthropic TypeScript SDK gets described twice, once in its doc comment and once in its changelog line. Which changelog receives the line depends on which package the pull request modifies, since every package in the repository keeps a changelog of its own. Both rules come from the CLAUDE.md of anthropics/anthropic-sdk-typescript, and the per-package file is named `CHANGELOG.md`.